**Q: Where in the TypeScript client do I tell the Claude API which workspace I mean? My key isn't limited to just one.**

Send the `anthropic-workspace-id` header, which exists for Claude API keys that are not scoped to one workspace. Its value is a workspace ID, which has the form `wrkspc_...`. In the TypeScript SDK you set it when constructing the client, through the constructor's `defaultHeaders` option:

```typescript
import Anthropic from "@anthropic-ai/sdk";

const client = new Anthropic({
  defaultHeaders: { "anthropic-workspace-id": "wrkspc_..." },
});
```

Replace `wrkspc_...` with your own workspace's ID. No key appears in this snippet because the client resolves credentials from the environment, such as `ANTHROPIC_API_KEY`.